**The no-change arm of the Claude Sonnet 5 triage test**

The no-change arm was the baseline in Anthropic's triage-agent test of August 24, 2026, run on Claude Sonnet 5 with the Claude API's 5-minute prompt cache. It stayed at the default effort for every request, altered nothing, and cost $0.81 USD per session. Each arm that day had five sessions, priced from the usage fields at list prices. The baseline differed from the other arms in its starting point too: the arms that made cache-breaking changes began at low effort.